**Code review: a Python helper that downloads any file from the Claude Files API**

The pull request adds this code, which uses the Anthropic Python SDK's stable namespace and is meant to run for every `file_id` that the application has stored:

```python
file_content = client.files.download(file_id)

file_content.write_to_file("downloaded_file.txt")
```

**Comment 1: uploads cannot be fetched back.** The calls are correct, but the stored IDs include files that we uploaded ourselves. Those carry `"downloadable": false` in their metadata, and a download attempt returns a 400 error. Only files created by skills or the code execution tool can be downloaded, so please check `downloadable` first and skip the rest.

**Comment 2: handle the 404.** An ID that doesn't exist, or one that the caller has no access to, produces a file-not-found error with this kind of body:

```json
{
  "type": "error",
  "error": {
    "type": "not_found_error",
    "message": "File `file_011CNha8iCJcU1wXNR6q4V8w` not found."
  },
  "request_id": "req_011CQFYcrRp7mCHLDsAYT8Qt"
}
```

Our log message should mention both causes, because the same 404 covers a missing file and an inaccessible one.

**Comment 3: agent results need the right directory.** The description says this helper will also collect results from Managed Agents sessions. Files that the agent writes to `/mnt/session/outputs/` are downloadable with the Files API, so make sure our instructions send results to that path.

**Comment 4: pace the loop.** File-related calls are limited to roughly 500 requests per minute. If our volume needs more, a higher limit can be requested from Anthropic sales at sales@anthropic.com.